Five minutes of inactivity on an API key, or one hour on a subscription, is enough for a Claude Code conversation to lose its cached state, after which the next turn must process the full history as input once more. Each turn restarts that countdown. Picking up an old session nearly always incurs the same reprocessing, both because the cached state has usually lapsed and because launching rebuilds the system prompt. API key users who want the longer, hour-long lifetime for the prompt cache can set `ENABLE_PROMPT_CACHING_1H=1`.